**We're past local testing with MCP tunnels. A colleague says production means Kubernetes. Is that the only choice?**

Kubernetes is one of two choices. MCP tunnels on Claude Platform, a research preview feature that connects Claude to private MCP servers, offer these production deployments:

- **Docker Compose** is a hardened single-host deployment that works with or without programmatic access.
- **Helm** is a Kubernetes deployment with automatic credential management.

A team running one host can use the Docker Compose deployment, while a team on Kubernetes would use Helm. The quickstart also uses Docker Compose, but with manual credential provisioning as the shortest path for local testing, and it is separate from the hardened production deployment.